**Why the `closed` guard comes first among custom tool arms (Managed Agents, Rust)**

A custom tool call that shows up with its answer already delivered must be skipped. This happens in Claude Managed Agents (beta) because the server's result may reach the client ahead of the call. The skip arm sits before the general `AgentCustomToolUse` arm so that it takes such calls first. Its `HashSet`, here `closed`, is filled from `custom_tool_use_id` on each `UserCustomToolResult` event, and the same handler clears that ID from the approved calls.

```rust
// Event = BetaManagedAgentsStreamSessionEvents
match event {
    Event::AgentCustomToolUse(call) if closed.contains(&call.id) => {}
    Event::AgentCustomToolUse(call) => { /* run, confirm or ignore */ }
    Event::UserCustomToolResult(result) => {
        approved.remove(&result.custom_tool_use_id);
        closed.insert(result.custom_tool_use_id);
    }
    _ => {}
}
```